To confirm that the Transcripts and Safety Cases your team reads will go to the right bucket, compare two places in the Claude Console. One is your choice under **Safety Case and Transcript storage**. The other is on the Workspaces page: select the workspace, find **Data retention**, and read **Cases, transcripts**. They should name the same bucket. A different bucket or an absent entry means your Anthropic account team needs to hear from you before real traffic starts. The check is part of Enterprise Frontier Safeguards (beta) setup on Claude Platform on AWS.